**Does the self-hosted exception carry over to HIPAA?**

*I noticed self-hosted Claude Managed Agents get special treatment for zero data retention, so I assume the same goes for HIPAA.*

That exception is about zero data retention (ZDR) only: Managed Agents are not eligible for ZDR, except for self-hosted Managed Agents under Legacy ZDR. HIPAA is a separate status. Claude Managed Agents (beta) are not eligible for HIPAA, and this applies to all Managed Agents sub-features. Event deltas, the live previews of an agent's response text, are one of those sub-features, so they are not eligible either.

The status covers these endpoints:

- `/v1/agents`
- `/v1/sessions`
- `/v1/environments`